When a helper in the Anthropic C# SDK meets a wire shape it can't interpret, or a required field is absent, the problem is data that doesn't match the SDK's model types. JSON that refuses to deserialize and a `Validate()` call that fails fall in the same category. All four cases share one exception type, which hand-written code in anthropics/anthropic-sdk-csharp throws more than any other: `AnthropicInvalidDataException`.